Both `2026-10-21` and `server-side-fallback-2026-07-01` contain a date, yet they belong in different headers of a raw HTTP call to the Claude API. The bare date is the API version, which a request is required to state. The longer string is a beta feature ID, here the one for refusal fallbacks on Claude Fable 5.2, and an ID of that kind is required only when the request uses a beta feature. The API version goes in `anthropic-version`, and beta feature IDs go in `anthropic-beta`.